GitHub MCP server access is the piece that lets a Claude Managed Agents (beta) agent generate pull requests. Mounting a repo with a `github_repository` resource is not sufficient: that resource stops at the filesystem and git, meaning the agent can edit files, commit and push a branch. To produce the pull request itself, the agent must also be connected to GitHub's MCP (Model Context Protocol) server.